Two kinds of information are recorded when the research-agent PDF skill in anthropics/claude-agent-sdk-demos prepares a form without fillable fields: the pixel size of each page image, and a description of each field to be filled. Its FORMS.md puts both in `fields.json`, each under its own top-level key. Page sizes, given as `image_width` and `image_height` beside a `page_number`, go in the list called `pages`. The individual fields go in the list called `form_fields`.

```
{
  "pages": [
    // additional pages
  ],
  "form_fields": [
    // additional form field entries
  ]
}
```